# Architecture decision record: a purchasing agent with mixed tools

**Context.** A purchasing agent on the Claude API has 24 definitions in its `tools` array. The question is which of them Claude should call from code through programmatic tool calling, a feature that needs the code execution tool at `code_execution_20260120` or later.

**Excluded by the platform.** The supplier catalog arrives through an MCP connector, and connector tools cannot be called programmatically. The agent fills vendor web forms with `browser_toolset_20260801`. That toolset, like `computer_toolset_20260801`, accepts only `"direct"` in `allowed_callers`.

**Excluded by fit.** The `confirm_order` tool needs a buyer's immediate answer before the next call. Tools that require user feedback between calls suit the feature poorly.

**Candidates.**

- `get_stock_level` fans out over many warehouses, the same shape as checking 50 endpoints or looking up 20 records.
- `list_invoices` returns large results that code can filter, aggregate or summarize before Claude reads them.
- `search_parts` drives repeated querying and result filtering, the pattern of agentic search and retrieval.

**Expected benefit.** In production API traffic, requests with 10 to 49 tool definitions typically save 20 to 40 percent of tokens, and 24 falls in that band. Anthropic's internal evaluation of a production Claude model on a 75-tool project-management agent benchmark found roughly 38 percent fewer billed input tokens with unchanged task accuracy. Neither figure is a promise, since savings depend on workload shape.

**Decision.** Run a representative traffic sample twice, once with `allowed_callers` set on the three candidates and once without it. Compare billed input tokens, and enable the feature broadly only if that comparison supports it.